A Performance Max campaign on Google Ads, a lead form on Meta Ads and a responsive search ad on Microsoft Ads can all be created from Claude with a single plugin, by its listing's account. The same description adds Google Ads Search and Display campaigns; Meta Ads campaigns, ad sets and ads; Microsoft Ads ad groups and keywords; and campaigns, ad groups and ads on TikTok Ads and ChatGPT Ads. The plugin in question is Windsor.ai for Paid Media, made by Windsor.ai.